**Cutting the token count of very short answers**

A team reviewing usage sees `"output_tokens": 31` for an example `claude-opus-5-6` reply whose visible text was one letter. The `thinking` block in that Messages API response had an empty `thinking` field, because no thinking summary was requested, but an empty field doesn't make the thinking free. It's charged as output all the same. The setting that brings the figure down is effort: a lower level spends fewer tokens.